After Lucía changed her language school's tutoring app so that its Claude calls return complete message objects, students began seeing object printouts instead of sentences. The app, written in Python against Claude on Google Cloud's Vertex AI, needs the full message because responses can mix text blocks with tool use blocks, which are Claude's requests to run a function. The screen needs only the words.

A small helper handles the display side:

```python
def text_from_message(message):
    return "\n".join(
        [block.text for block in message.content if block.type == "text"]
    )
```

It goes through `message.content`, keeps the blocks whose `type` is `"text"`, and joins their `text` values with newlines. Other blocks are left out of the result. Lucía keeps the full messages in the conversation history and calls `text_from_message` when showing Claude's final response to a student.